Every night a brewery's job scheduler starts a Go program that reconciles keg inventory with help from Claude Managed Agents. The scheduler hands the program its credential as a plain string at startup, and the machine has no Anthropic variables set and no saved login. How does that string reach the client?

The Anthropic Go SDK accepts an explicit key through `option.WithAPIKey`, from the package `github.com/anthropics/anthropic-sdk-go/v2/option`:

```go
client := anthropic.NewClient(
    option.WithAPIKey(keyFromScheduler), // string supplied at startup
)
```

This form is meant only for cases where a specific key must be injected, as the scheduler requires here. When the same developer runs the program at her desk, the better choice is `anthropic.NewClient()` with no arguments, which finds `ANTHROPIC_API_KEY`, `ANTHROPIC_AUTH_TOKEN` or an `ant auth login` profile, so no key is written into the code.